Light backgrounds and highlights in the Arctic Frost theme take the hex color `#d4e4f7`, named Ice Blue. Clean backgrounds and text take `#fafafa`, named Crisp White. These roles are set in the palette of Arctic Frost, a winter-inspired theme that the theme-factory skill defines in `skills/theme-factory/themes/arctic-frost.md` within Anthropic's anthropics/skills repository on GitHub.